`user.interrupt` pauses work on the current outcome of a Claude Managed Agents (beta) session, where an outcome is a rubric-graded target for the agent. The stream then carries a `span.outcome_evaluation_end` event whose `result` is `interrupted`, and a new outcome can be started. The end event is emitted even when the grader had not begun evaluating. In that case no `outcome_evaluation_start` event fired before the interrupt, so the end event's `outcome_evaluation_start_id` field is an empty string.